The orchestration mode example for the Claude API is deliberately small. It is a single file showing a session-level switch under which the model fans substantive tasks out to parallel subagents. A harness (the program that runs the agents) meant for real workloads would typically add three things: sandboxed orchestration scripts that run in an isolated interpreter, durable journaling that survives process restarts, and budget enforcement through a hard cap on subagents launched in a session.